**Q: Max tool calls per run on Dust, and why did it change?**

Up to 24, as of Anthropic's case study on Dust. The AI agent platform redesigned its execution loop to support that number once Claude could chain many steps accurately. Earlier models had produced truncated or unreliable results past a handful of tool calls. Dust co-founder and CTO Stanislas Polu explained why the old settings had to go: "Our existing defaults, three tools per run with a maximum of eight, were too restrictive." He added, "The model would hit the tool limit and produce truncated results." The case study does not name the Claude versions involved.